# How to Validate and Test a Claude Code Plugin Skill

Validation of a plugin skill is different from validation of a generic skill, according to the skill-development skill in Anthropic's plugin-dev plugin. Step 5 of its skill creation process, "Validate and Test", sets out eight checks. They refer to `SKILL.md`, the skill's required file, which has YAML frontmatter followed by a Markdown body.

**Work through the eight checks**

1. Confirm that the skill directory is in `plugin-name/skills/skill-name/`.
2. Confirm that `SKILL.md` has frontmatter with a name and a description.
3. Look for trigger phrases: the description should include specific user queries.
4. Verify that the body is in imperative/infinitive form, not second person.
5. Test progressive disclosure, the practice of keeping `SKILL.md` lean (~1,500-2,000 words) and putting detailed content in `references/`.
6. Check that every referenced file exists.
7. Check that the examples are complete and correct.
8. Test the scripts, which must be executable and work correctly.

**Ask the skill-reviewer agent**

The same step recommends the skill-reviewer agent. Ask:

```
Review my skill and check if it follows best practices
```

Three things get the agent's attention: description quality, content organization and progressive disclosure.

**Try the skill in a local install**

Install the plugin locally with the `--plugin-dir` option:

```bash
cc --plugin-dir /path/to/plugin
```

Then ask questions that ought to trigger the skill, and verify that it loads correctly.